Claude Opus 4.1 became the subject of retirement warnings in Claude Code 2.1.353, a release of Anthropic's agentic coding tool. Two dates apply, one for each provider. The model retires on Amazon Bedrock on January 8, 2027, and it was retired on Vertex on September 14, 2026. Users who see the warning switch to another model with the `/model` command.